**Q: Can I symlink Claude Desktop's Linux managed settings file to a shared config location and let our admin group edit it?**

No on both counts. The file `/etc/claude-desktop/managed-settings.json`, which holds the keys that connect Claude Desktop to Claude for Government on Linux, must be a regular file, not a symlink. The file and its directory, `/etc/claude-desktop`, must both be owned by root, and neither may be group-writable or world-writable, which rules out giving an admin group write permission. Check ownership and permissions on the directory as well as on the file. The Linux configuration file topic in the Claude Desktop documentation describes what the app does when the permissions are wrong.